Video clip selection is a feature of Pulpit AI, the tool that turns pastors' sermons into content. As Anthropic's case study describes it, Claude analyzes the transcript of a sermon to identify impactful moments. The feature then creates video clips from those moments and gives them appropriate titles and categories. It is one of several Claude-powered features that Pulpit AI offers to pastors and congregation members.